With about 15 minutes and a conversation with Claude or any other AI they choose, a student can go from setup through information gathering and self-reflection to a career map, a summary of potential paths with roles of interest and skill gaps. The time is an estimate, and there is no need to rush. This four-stage activity is the "Career exploration & self-discovery" exercise in "AI in career planning," a lesson in Claude Academy's AI Fluency for Students course.